Fast mode for Claude Opus 5.6 delivers faster output at premium pricing, and it is available on Claude Models on Google Cloud in both the Anthropic managed and Google managed offerings. A request turns it on with this field:

```json
"speed": "fast"
```

On the Google managed offering, the field goes on a Messages API request, and Google Cloud sets the prices.